Luis writes outbound copy for a payroll vendor, and every draft he produces for finance directors makes the same pitch. His manager has asked to see real alternatives side by side before the team picks a direction.

One of the six skills in the Enginy plugin for Claude, `campaign-angle-finder`, is built for this comparison. According to Enginy's marketplace listing, it compares three ways to approach the same buyer. Each way is a campaign angle, and for each angle the skill gives three things:

- a distinct opening line
- a pain point
- a reason to reach out

The buyer stays fixed while the approach changes, so Luis can bring his manager three options aimed at the same finance director. They can then judge the angles against one another on the opening line, the problem each one names and the stated reason for making contact.